**Why did the Model Context Protocol project need a succession rule at all? Surely it already had leaders.**

It had leaders but no plan for losing them. When SEP-2085 was created on 2025-12-05, the MCP governance document named Justin Spahr-Summers and David Soria Parra as Lead Maintainers (BDFLs), yet it said nothing about what would happen if one of them, or both, stepped away. An unexpected departure could therefore have left it uncertain who led the project and who held decision-making authority. SEP-2085 closed that gap with a defined succession process. It is a Final SEP preserved as a historical record, and it does not reflect later changes.